The Viator app for Claude, a travel-experience search and booking app, begins with two pieces of information from the user: where they are going and what interests them. From there the user can narrow the results by four criteria, which are destination, dates, price range and categories. Viator's listing describes this as a way to move from a broad idea, such as "things to do in Paris", to options that fit the user's plans and budget.